A nonprofit's fundraising coordinator finds a past donor's email address in a spreadsheet that is several years old. Before sending a personal appeal, she wants to know whether a message to that address would arrive.

The RocketReach plugin for Claude Code and Cowork has a component for this case, `verify-email`, which checks whether an address the user already has is deliverable. It works in three steps. It confirms the format of the address, checks that the domain accepts mail, and probes the mailbox on the receiving mail server. The checks thus cover the text of the address, its domain and the individual mailbox. According to the plugin's Claude marketplace listing, the results it returns include valid, invalid and catchall. The coordinator supplies the old address and reads the result before deciding whether to send the appeal.